When an API key lacks permission for a resource, the Claude API answers 403. C# code catches that as `AnthropicForbiddenException`, whereas Python and TypeScript code catches `PermissionDeniedError`. A credential problem returns 401, which is `AnthropicUnauthorizedException` in the C# SDK and `AuthenticationError` in the other two. For a 422, the C# name is `AnthropicUnprocessableEntityException`, and the Python and TypeScript name is `UnprocessableEntityError`. Anyone translating handlers into C# should note that the 401 and 403 names use different words altogether.